**Q: I figured the Data Analyst plugin's statistical-analysis skill would go straight to calculations when checking for repeating patterns in a time series. Isn't that how it works?**

Not quite, because the skill puts looking before calculating. To detect seasonality, meaning periodic patterns in the data, Anthropic's statistical-analysis skill starts by plotting the raw time series for visual inspection. Next it computes day-of-week averages to see whether there is a clear weekly pattern, then month-of-year averages to see whether there is an annual cycle.

The procedure ends with a rule for comparing periods. The skill says to always use year-over-year (YoY) or same-period comparisons, so that trend is not conflated with seasonality.